Marta leads a small development team at a dental software company. Her developers use Claude in the terminal under the company's health-data setup, yet when she asks about running work in the cloud, she is told it isn't available.

Her Claude Enterprise organization may have the earlier HIPAA configuration rather than the unified one. The earlier HIPAA configuration is for Claude Code (local mode) and Cowork (local mode), meaning local sessions in the terminal or in Claude Desktop. Under it, cloud sessions, cloud scheduled tasks, and Remote Control aren't available. The unified HIPAA configuration does include them. To get them, the Primary Owner applies the unified configuration and an Owner then turns the features on; only after both steps does the company's Business Associate Agreement (BAA) with Anthropic cover them. Marta's first move is to find out which configuration is applied.